**Q: Experienced with Claude Code, but I haven't tried delegation yet. What's the prompt to hand a security pass over our API code to a separate agent?**

Ask for a subagent by name in plain language. A subagent is an agent that Claude Code delegates a task to, and a security review is one such task. Tell Claude Code which directory to cover and ask for a report of the findings:

```text
use a subagent to review src/api/ for security issues and report what it finds
```

The prompt has three parts: the instruction to use a subagent, the scope (`src/api/`), and the request to report back. Replace `src/api/` with the path in your own repository that you want reviewed before you send it.